**Q: Our budget for testing latency changes on the Claude API is tight. I figured the confirmation run at the end is the obvious thing to skip, since we'll already have numbers. Right?**

That is the part to protect. A measured latency search tries many changes on your eval in stages, and the numbers it reports come from the final re-run. Before spending on anything else, set aside enough for that re-run, which is one fresh full pass over the eval. Also reserve two rounds of removing each kept change once, the step that shows each change's share of the result.

When money or time is short, cut the rest of the plan first. The reserve is reduced only after the plan has been.